At a travel agency, Dario planned to write a wrapper that guesses what the assistant meant and silently repairs bad dates before they reach his booking tool. He assumed the assistant could never fix its own input.

Model Context Protocol (MCP) proposal SEP-1303 (created 2025-08-05, Final) says that language models can learn from tool input validation messages and retry a `tools/call`, the request that invokes a tool, with corrected parameters. This holds only if the feedback reaches the model's context window. Dario's MCP server can deliver it as a Tool Execution Error, a tool result flagged `isError`:

```typescript
"result": {
  "content": [
    {
      "type": "text",
      "text": "Dates must be in the future. Current date is 08/08/2025"
    }
  ],
  "isError": true
}
```

In the proposal's example, the model then retries with `departureDate: "12/12/2025"`. SEP-1303 is a historical record, and the current specification sets the requirements.